**Q: Every ticket that hits our support bot kicks off a Claude Managed Agents run. Where in the codebase should the `agents.create` call sit?**

Put it in setup code that runs once, away from the ticket handler. Agents are persistent: `client.beta.agents.create` gives you an ID to save, and every later session refers to that ID. Creating an agent for each incoming request is a known pitfall.

In Python, the handler then needs only the session call:

```python
def start_run(client, agent_id, environment_id):
    # agent_id was saved when setup called client.beta.agents.create
    return client.beta.sessions.create(
        agent=agent_id,
        environment_id=environment_id,
        async_tools={"type": "enabled"},
    )
```

The recommended way to do the setup is to keep the agent definition in a version-controlled file and sync it with the `ant apply` CLI command.